**Q: Did Anthropic write the code of conduct for the claude-tag-plugins repo from scratch?**

No. The Code of Conduct in the GitHub repository anthropics/claude-tag-plugins, kept in the file `CODE_OF_CONDUCT.md`, is adapted from the Contributor Covenant, version 2.0. That version is available at https://www.contributor-covenant.org/version/2/0/code_of_conduct.html. One part has a different origin: the Community Impact Guidelines, which community leaders use to decide the consequences of a violation, were inspired by Mozilla's code of conduct enforcement ladder. The repository itself holds plugins that connect @claude to common SaaS services, such as Asana, BigQuery and Datadog.